**All models fail behind a gateway set by `ANTHROPIC_BASE_URL`**

Routing Claude Code through an LLM gateway can make each model report "There's an issue with the selected model". Look at what the gateway and the upstream behind it accept: Claude Code's requests include, by default, `defer_loading` on tools, `tool_reference` blocks, and the enabling `anthropic-beta` header. Releases earlier than v2.1.304 kept the feature off behind a gateway until `ENABLE_TOOL_SEARCH` switched it on. The feature these fields belong to is tool search.